The Flutter setup guide in the Video SDK skill of the Zoom plugin, a partner-built Claude plugin in Anthropic's knowledge-work-plugins GitHub repository, opens with a Windows tooling baseline: install Flutter and verify it before wiring in the Zoom SDK. Its example makes a shallow clone of Flutter's stable branch, then checks the version and runs the verbose doctor command.

```bash
git clone https://github.com/flutter/flutter.git -b stable --depth 1 C:\users\dreamtcs\tools\flutter
C:\users\dreamtcs\tools\flutter\bin\flutter.bat --version
C:\users\dreamtcs\tools\flutter\bin\flutter.bat doctor -v
```

The install location is only an example. When Flutter is not on the shell's PATH, the guide says to use the full `flutter.bat` path for all commands.